The CLAUDE.md of anthropic-sdk-ruby advises contributors to format only the files they touched, for example:

```sh
bundle exec rubocop -a <files>
```

CI doesn't check formatting, so a whole-tree `./scripts/format` also reflows long lines and restyles `rbi/` and `sig/` files that the contributor never opened. Rubocop runs with `Layout/LineLength` excluded, which means line length is never what fails CI. Missing parentheses do fail it, and so does trailing whitespace, which is easy to pick up while resolving a sync conflict.